SEP-414, a Final Model Context Protocol (MCP) proposal created on 2025-04-25, is backward compatible. Its contribution to the MCP specification is documentation of conventions that already existed for carrying OpenTelemetry trace context in the `_meta` field. That documentation consists of a statement on the value formats of `traceparent`, `tracestate` and `baggage`, a non-normative example, and a note explaining why these keys are an exception to DNS prefixing in `_meta`.